A car-dealership chat vendor is setting next quarter's subscription price and needs a cost estimate. A typical month on Claude Fable 5.1 involves 50 million input tokens, 5 million output tokens, and 200 million tokens read from the prompt cache.

Claude Fable 5.2 and Claude Mythos 5.2 cost less than Claude Fable 5.1 and Claude Mythos 5.1. In USD per million tokens, input falls from $10 to $8, output falls from $50 to $40, and prompt cache reads fall from $0.25 to $0.20.

For those three items, the vendor's month on Claude Fable 5.1 comes to $500 + $250 + $50 = $800. The same token counts on Claude Fable 5.2 come to $400 + $200 + $40 = $640.

Cache read prices differ by model, so the $0.20 and $0.25 figures belong to these models only and shouldn't be reused for others.